**My plan for our CLAUDE.md is to anticipate everything Claude Code might conceivably need and write it all down up front. That's the recommended approach, yes?**

Anthropic's guide to CLAUDE.md files recommends otherwise. In its words, "Each addition should solve a real problem you have encountered, not theoretical concerns about what Claude might need." So the test for a new entry is whether your team has actually hit the issue it addresses. The guide gives the file, which holds persistent project context for Claude Code, several purposes: providing architectural context, establishing workflows, and connecting Claude to your development tools. Content should serve those purposes in response to problems you have really met.